**Q: My coworker says that once Claude is hooked up to Google Workspace, it only looks at documents, so my email and calendar are out of reach. Is that right?**

That belief is too narrow. According to Anthropic's page for its on-demand webinar "Claude for Work: Unlocking the power of Claude with research and the Google Workspace integration," Claude can search across a user's Google mail, calendar and documents, and the web as well. Two capabilities are involved: Research, which conducts multiple searches across connected internal data and the web, and the Google Workspace integration. Anthropic's page says the result of this searching is "comprehensive, well-cited answers," and the webinar's live demonstrations show Claude analyzing emails and calendar events as well as documents.